Devon has a dependency upgrade running remotely and remembers, while in his terminal, that the lockfile also needs regenerating. He runs `claude` with the session's ID and gets back `Attaching to an existing cloud session is not enabled for your account.`

That Claude Code error means `--cloud <session-id>` was run without `-p`. To send a message to an existing cloud session from the terminal, put the text after `-p` and pass the session ID to `--cloud`:

```bash
claude -p "also regenerate the lockfile" --cloud <session-id>
```

The general form is `claude -p "your message" --cloud <session-id>`. Devon reruns his command with `-p` and his note, and the instruction goes to the cloud session. The command requires signing in with a claude.ai account.